WSL, short for Windows Subsystem for Linux, can host the `ant` CLI that signs you in to the Claude API from a Windows computer. Install it there with the curl command:

```bash
curl -fsSL https://platform.claude.com/install/ant.sh | sh
```

One condition follows from signing in inside WSL: run your code inside WSL as well, so that it finds the sign-in.